A document styled to match Anthropic's brand needs one typeface for its headings and a different one for its running text. Lora is the choice for body copy, with Georgia as the fallback if Lora is unavailable. For headings the font is Poppins, backed up by Arial. These pairings come from the Typography part of the brand-guidelines skill ("Anthropic Brand Styling") in the anthropics/skills repository.